A gap tracker, a policy diff archive and a comment-period calendar are three of the records kept for a lawyer who follows regulatory change with Anthropic's legal plugins. The fourth is a practice profile, where the user's regulator watchlist, materiality thresholds and feed cadence are stored. The plugin that keeps this set of four is `regulatory-legal`, published in the `anthropics/claude-for-legal` repository on GitHub.